Before launching a chat filter for a secondhand marketplace, a quality tester needs to know whether it handles polite, hostile and borderline conversations sensibly. Rewriting the instructions for every trial would be slow.

Templates from the Anthropic Console prompt generator, announced May 20, 2024, can serve as an evaluation tool for this. Their variables, the input fields where custom data is inserted, are written in handlebars notation, meaning a name inside double curly braces:

```
{{CODE}}
```

Because the changing data goes into such fields, different inputs can be tried with one template. Anthropic's illustration is a content moderation template: a developer can upload a content policy and a range of different chat transcripts to see how Claude behaves. The tester can do the same with the marketplace's policy and varied transcripts, checking that the application responds appropriately across a variety of situations.